Adding another value to a key widens a Claude Platform project tag filter, and adding another key narrows it. The reason is the matching rule in the Usage and Cost Analytics API: OR among one key's values, AND between keys. A filter can't grow indefinitely, though. Seven values on each of three keys make 21, and that request fails with a `400` error, since 20 tag values is the most that a single request can filter by. These rules are part of the beta named by `analytics-usage-cost-2026-08-24`.